**What each refusal field proves in Managed Agents: a short exercise in logic**

Managed Agents reports a refused turn, one that a safety classifier stopped, on the `session.status_idle` event. Streaming refusals in Managed Agents have Beta status on the Claude API and Claude Platform on AWS, the two platforms that also list them as Available in the Messages API. Two fields on the event carry evidence, and each one supports fewer conclusions than it seems to.

| Observation | Valid conclusion |
| --- | --- |
| `stop_reason.type` is `"refusal"` | Treat the turn as refused. |
| `stop_details.type` is `"refusal"` | Treat the turn as refused. |
| `stop_reason.type` is `"end_turn"` | None yet, because refused turns can report it. |
| `stop_details` is `null` | None yet, because refused turns can have it. |

The last row is a one-way implication. "Not refused" always gives a `null` `stop_details`. Reading it backward, from `null` to "not refused", is an error.

The third row explains a possible bug. A handler whose whole test is `stop_reason.type == "refusal"` can see `"end_turn"` on a refused turn and count that turn as completed.

Since the first two rows are each sufficient and neither is guaranteed, the correct operator is OR. In Python, over the event's parsed JSON:

```python
def was_refused(idle_event: dict) -> bool:
    types = [
        (idle_event.get(field) or {}).get("type")
        for field in ("stop_details", "stop_reason")
    ]
    return "refusal" in types
```

An AND would be wrong. It would miss a refused turn with `"end_turn"`, and it would miss a refused turn whose `stop_details` is `null`.